A product owner tracks one large feature that breaks into several smaller pieces, and wants to see how much of it is done and when it lands. Scenario 4 of the Canopy `BUILD_PLAN.md`, in the archived anthropics/riv2025-long-horizon-coding-agent-demo repository, spells out how the JIRA-like Canopy app must handle this with epics, the issues that group child issues.

The tester creates an epic called "User Authentication", then links the story "Login page UI" and the bug "Password reset broken" to it through the Epic field. The epic's detail panel must list its child issues with progress. After one child is marked Done, the progress must update, to 33% if 1 of 3 is finished. In the Roadmap view the epic must appear as a timeline bar, and once a due date is set, the bar must reflect the dates.